# Template: an inventory record for each `wag` credential

A `wag` credential stores the settings for a workload authorization grant, the beta Claude Managed Agents feature that lets an agent call an MCP server as itself. Keeping a record outside the vault is useful because the `auth` fields can't be edited and some vanish on archive.

| Column | Example | Note |
| --- | --- | --- |
| Vault ID | `vlt_011CZkZDLs7fYzm1hXNPeRjv` | One vault per account when accounts share a URL |
| `mcp_server_url` | `https://mcp.example.com/mcp` | At most 2,047 characters |
| `scope` | `tickets:read` | At most 512 characters and 16 values |
| `aud_tenant` | `acme-prod` | At most 256 characters |
| `issuer` | `https://identity.anthropic.com/issuers/iss_abcdefghijklmnopqrstuv` | Returned in the response |

**Fill it in while the credential is active.** After archiving, the credential has no value for `scope`, `aud_tenant` or `issuer` (`Scope`, `AudTenant` and `Issuer` in C# and Go). Changing an `auth` field requires archiving or deleting the credential and creating a new one, so the record is what you rebuild from.

**Give each account its own row.** If `acme-prod` and `acme-sandbox` sit behind the same MCP server URL, they need two credentials in two vaults, each with `aud_tenant` set to that account's identifier. The rows share a URL and an issuer, and differ in vault ID and `aud_tenant`. The vault ID tells whoever creates a session which vault to reference. Only the wanted account's vault should be referenced, since a session uses one credential for each server URL.